`allowed-tools` is the optional frontmatter field that sets which tools a legacy Cowork plugin command can use. Anthropic's create-cowork-plugin skill shows three patterns for it: a list of specific tools, Bash restricted to specific commands, and an array naming specific MCP tools.

```yaml
# Specific tools
allowed-tools: Read, Write, Edit, Bash(git:*)

# Bash with specific commands only
allowed-tools: Bash(npm:*), Read

# MCP tools (specific)
allowed-tools: ["mcp__plugin_name_server__tool_name"]
```